# Decision guide: does this key belong in a Claude for Government device profile?

Administrators who manage Claude Desktop for Claude for Government often find keys in the Claude Desktop configuration reference and wonder whether to add them to the device profile. Work through these questions in order.

**Is it one of the connection keys?** `bootstrapUrl` (set to `https://<claude-for-government-host>/gateway-api/user/bootstrap`), `disableDeploymentModeChooser` (set to `true`), and, on Claude Desktop 4.16336.0 or later, `deploymentMode` (set to `3p`) go in. They are sufficient to connect the app, since Claude for Government provides the rest for each user after sign-in.

**Does it set up a different sign-in provider?** Leave it out. `bootstrapOidc`, `inferenceGatewayOidc`, and similar keys are incompatible with Claude for Government, which offers no way to connect the app straight to your identity provider.

**Does it label the connection in the app's window?** Leave it out. `deploymentDisplayName` and `deploymentDisplaySubtitle` are thrown away when the app downloads the user's configuration after sign-in.

**Does it switch a product on or off?** Leave it out and change Product availability on the portal's Config page, which is what the app obeys for Chat, Cowork, Code, and Advanced file analysis. Examples of keys to omit are `desktopHome`, `coworkTabEnabled`, and `chatAdvancedFileAnalysisEnabled`.

**Is it anything else?** Add it only when the Claude for Government documentation calls for it or the configuration reference tags it **MDM only**. Otherwise it will probably do nothing: once the user's configuration loads, Claude Desktop ignores the profile's value for most other keys, even ones the Config page has no setting for.